Adaptive thinking and extended thinking are two different thinking modes on Claude models. With adaptive thinking, the model decides how much to think, steered by effort. Extended thinking is the manual `budget_tokens` mode found on earlier models. Claude Opus 5 and Claude Haiku 5.5 have adaptive thinking. Claude Fable 5.2, Claude Opus 5.6 and Claude Sonnet 5.6 have it as well, with the added property that it is always on for those three models.